A note-taking app turns a lecture transcript into an outline of topics, subtopics, and sub-subtopics to any depth. The developer made each topic's `children` point back to the top of the schema with `"$ref": "#"`, saw that the request was accepted, and assumed nesting would work.

Acceptance doesn't mean support here. For structured outputs, which make Claude follow a JSON Schema, the Claude API accepts a reference to the root schema outside `$defs` and `definitions`, yet recursive schemas aren't supported. Recursion through `$defs` or `definitions` returns a 400 error outright.

A tree should come back as a flat array in which every item names its parent:

```json
{
  "type": "array",
  "items": {
    "type": "object",
    "properties": {
      "id": { "type": "string" },
      "parent_id": { "type": ["string", "null"] },
      "heading": { "type": "string" }
    },
    "required": ["id", "parent_id", "heading"],
    "additionalProperties": false
  }
}
```

Top-level topics get a `null` parent, and the app rebuilds the nesting in code.